**A chart or image vanished while typing in Claude Docs**

When a picture, video, or chart disappears the moment you type, it was selected, and the typed text took its place. Undo restores it: press Cmd+Z (Ctrl+Z on Windows). Claude Docs selects such an item as a single object whenever you arrow onto it with the cursor. That selection is also the way to its controls by keyboard, since Cmd+F6, or Ctrl+F6 on Windows, then jumps to the object's buttons and Escape returns you to the text.